**REVIEW.md (anthropic-sdk-csharp): casing of public names**

`REVIEW.md` in anthropics/anthropic-sdk-csharp, the official Anthropic SDK for C#, sets casing rules for new hand-written public names, parameters and options in PascalCase and camelCase. An initialism is written like a word unless it has two letters. `Id` and `Ids` are used even where generated code has `ID`. A product name that isn't an initialism keeps its capitals.

```text
ApiKey
AwsClient
IPAddress
Id
Ids
GitLab
```

A word in the wrong case is reported as Important, unless the name overrides or implements an existing one, or is the same option on another client.